**Q: Some requests in our Claude app feel far slower than anything my eval results show. I assumed `latency_s` captured the full wait, retries included. Doesn't it?**

It doesn't if you use the eval runner scaffold's value. The scaffold's `latency_s` omits two things: time spent waiting between retries, and attempts that failed. A task that failed, waited and then succeeded therefore shows a number without that extra time. When retries may be part of your slow tail (the slowest share of tasks), record the retry waits and the failed attempts separately, alongside `latency_s`. With those logged, you can check whether retries account for the slow cases in your latency hill-climb.